Customers who need zero data retention with Claude Opus 5.6 on Google's Agent Platform should speak to their Anthropic or Google Cloud account team and keep one particular setting switched off. Enabling that setting lets Anthropic access both sides of the exchange with the model: what you prompt and what it answers. On Claude Models on Google Cloud (Google managed), the setting is named data sharing.